**Q: I'm new to Claude Tag. What does my team actually gain by hooking up Google Drive, Calendar, and Gmail?**

The connection lets Claude ground its answers in your team's documents. In any channel where the connector is on, Claude can read documents, spreadsheets, calendar events, and email, so you can ask it about a named document instead of pasting the contents.

Claude connects with its own credential, not a person's, and the connector is shared. With Google sign-in, anyone in a channel where it's on can ask Claude to read whatever the signed-in account can see. For that reason, use a dedicated Google account rather than your own, and share only the folders and calendars Claude needs.